An elevator-maintenance firm ships a diagnostic helper to regional offices, some on Amazon Bedrock and some on Microsoft Foundry hosted on Azure. Mechanics work a fault over dozens of messages. The developer wants an Opus model and wants early messages shortened without discarding Claude's recent reasoning.

Compaction and preserved thinking, a beta feature of the Messages API, handles this. The API replaces older messages with its own summary, and the thinking in kept turns can stay valid. Two Opus models are listed, with different reach.

Claude Opus 5.5 appears on every listed platform, so it serves both sets of offices. Claude Opus 5.6 is not listed for Amazon Bedrock or Microsoft Foundry (hosted on Azure). It appears on the Claude API, Claude Models on Google Cloud (Google managed), Microsoft Foundry (hosted on Anthropic) and Claude Platform on AWS. The required beta header is `compact-2026-09-04`.